**If I want my Zoom Team Chat bot to answer with a language model, zoom-chatbot-claude-sample is the one to study, correct?**

Correct, according to the sample selection guide in the Team Chat reference of the partner-built Zoom plugin for Claude. The guide says to choose Zoom's `zoom-chatbot-claude-sample` if you want to integrate an LLM (large language model), if you need conversational AI, or if you want to see LLM integration patterns. The reference lists the project as a Node.js sample of Intermediate complexity, best for the "LLM integration pattern." Its repository is https://github.com/zoom/zoom-chatbot-claude-sample.